# Design note: which custom tool calls a Managed Agents client executes

**Context.** In Claude Managed Agents (beta), a custom tool runs in the developer's code. The session emits an `agent.custom_tool_use` event, and the client replies with a result. This note covers a Python client that follows dynamic workflow runs, whose threads can make such calls.

**Decision 1: gate on the permission.** The client executes a call only if `event.evaluated_permission` is `"allow"`. A value of `ask` means the call has paused for confirmation, either under `always_ask` or under `auto` with no determination. The branch below ignores those calls, so they wait indefinitely until a separate branch answers them. That branch should deny when nobody is attending, and it must never approve everything, because that would turn `always_ask` into always allow.

**Decision 2: keep execution in one function.** `call_tool` is written by the developer. It takes the tool's name and input and returns text, which goes back as a `user.custom_tool_result` whose `custom_tool_use_id` is the `id` of the calling event.

**Decision 3: tolerate a late answer.** The server may already have archived the calling thread when the result arrives, and it can then refuse the result with a 400. The client logs the message and continues with the stream.

```python
case "agent.custom_tool_use" if event.evaluated_permission == "allow":
    result = call_tool(event.name, event.input)
    try:
        client.beta.sessions.events.send(
            session.id,
            events=[{
                "type": "user.custom_tool_result",
                "custom_tool_use_id": event.id,
                "content": [{"type": "text", "text": result}],
            }],
        )
    except anthropic.BadRequestError as error:
        print(f"Answer to {event.name} refused: {error.message}")
```

The `try` surrounds only the send, so an exception raised inside `call_tool` is not mistaken for a refusal.